**Why is there no `status` on my local sessions?**

*I'm mapping local and remote Compliance API sessions into one table and assumed that the metadata matched.*

The two overlap but aren't identical, and local sessions carry no `status`.

For local sessions, which run on users' machines, the list and retrieve endpoints return the owner (`user.id` and email address), organization, workspace, `product_surface`, `created_at`, and `updated_at`.

For remote sessions, which run in the cloud, the list endpoint returns the owner, organization, status, timestamps, `product_surface`, and `scheduled_task_id`, which identifies the scheduled task whose run started a session. In a shared table, let the status column be empty for local rows.